**403 errors on model requests after deploying a Claude Code mod**

If Claude Code's model requests begin failing with a 403 once a policy mod, a code-running plugin, is in place, the mod may be denying Claude Code's own traffic along with other mods' calls. Those requests are recognizable by their origin, plugin `engine` in tier `core`, and a JavaScript check exempts them:

```javascript
if (next.origin.plugin === 'engine' && next.origin.tier === 'core') return next(e)
```

The line belongs in two places: the mod's `http.fetch` hook and any `.catch` handler attached to that hook.